**Which metric tells me how long users wait before Claude starts answering?**

*Our chat app streams replies from the Claude API. I don't care much about when the answer finishes. I want to know how long people stare at an empty bubble.*

The metric you want is time to first token, abbreviated TTFT. The clock starts when the prompt is sent and stops when the model generates the first token of its response, a token being the unit in which language models count text.

TTFT is particularly relevant in your setup. Streaming means Claude begins sending its response before the full output is complete, so when you stream in order to give users a responsive experience, the time until that first token is the number to watch.